**Certificate-pinning rules and Claude Code on Macs**

Administrators whose macOS rules pin the exact certificate that signs Claude Code had a step to take for Claude Desktop v4.23118.1, dated 2026-11-09: add the new certificate alongside the old one. That release moved Claude Code's signature to a newer Developer ID certificate from the same Anthropic team. A rule that checks the Team ID, Q6L2SF6YDW, needed no update.